**One of our Claude Enterprise members got an automatic raise on their spend limit. I changed the amount by mistake and then put it back to the raised figure. It'll still revert on schedule, won't it?**

It will not. An automatic raise, shown in the `auto_raise` field of a member's per-user `spend_limit`, ends for good once the limit is set to a different amount before the revert, whether through the Claude API or in claude.ai. The field becomes `null` and Anthropic does not revert the limit, even if a later write restores the raised amount. Only writing the same amount leaves the raise in place, and in that case the limit still reverts. An automatic approval in a later period can start a new raise on the same limit.